Checking on a task from a phone after starting it at a desk is possible for Claude Enterprise users when their organization permits it, because the task runs in the cloud and can be resumed on web or mobile. Having Claude work with files stored on the computer is also possible with the organization's permission, and it goes through the Claude desktop app. Both belong to unified Claude, the experience that brings chat and Cowork together.